The tres-report-analyzer skill in the TRES Finance plugin for Claude Code identifies TRES exports that have only a `raw_data` tab by their columns. COGS Lot columns indicate Cost Breakdown, and Rollup Parent TX Hash indicates Rollup Breakdown. About 8 columns including Sync Status indicate ERP Post-Sync. Price Source indicates Asset Fiat Values. Purchase Date with Remaining Quantity indicates Cost Basis Stack, whereas Sub TX Index with Is Taxable indicates Cost Basis Inventory. Wallet registry columns indicate Organization Wallets, and basic transaction columns indicate Transaction Ledger.